App Attest, the option that lets an app using Claude for Foundation Models ship without its own back end, adds a step to model selection. Data retention is a consideration tied to the model, so review it before settling on one. Claude for Foundation Models is the beta Swift package that makes Claude available in Apple's Foundation Models framework, and the model in question is the `ClaudeModel` value passed as `name:` to `ClaudeLanguageModel`.